**A 1M-capable model compacts or stops at 200K**

A Claude Code session on Sonnet 5 or another model with a default 1M window can still hit a wall at 200K tokens: it compacts the conversation if auto-compaction is enabled, and otherwise halts with the context-limit error. Raising the auto-compact window, say with `/autocompact 500k`, won't help, since that threshold can never exceed the model's context window, which is being counted as 200K. This is the behavior when `CLAUDE_CODE_DISABLE_1M_CONTEXT=1` is set in the shell or a settings file.